Mechanics at a bike-share operator report broken docking stations, and an agent should log each one in Linear. The developer wants the smallest configuration that lets it do so. Claude Managed Agents needs two linked entries on the agent: a declaration of the MCP (Model Context Protocol) server, and a tool entry that grants access to it.

```json
{
  "mcp_servers": [
    { "type": "url", "name": "linear", "url": "https://mcp.linear.app/mcp" }
  ],
  "tools": [
    { "type": "mcp_toolset", "mcp_server_name": "linear" }
  ]
}
```

All three declaration fields are required. `type` is `"url"`, `name` must be unique, and `url` is the server's endpoint, which uses the Streamable HTTP transport. The `mcp_toolset` entry points back to the declaration by repeating its `name` in `mcp_server_name`. No token goes in either entry; credentials come from a vault attached with `vault_ids` when the session is created.